Field technicians at an HVAC service company chat with a diagnostic assistant on Claude Opus 5.5. Its developer is removing the history edits that invalidate Claude's earlier reasoning and wonders whether each change needs a full quality review.

Most do not. Preserved thinking requires that the `system` prompt, `tools` and prior messages behind each `thinking` block come back unchanged, and the usual fixes are behavior-preserving by construction: they change how the history is carried, not what the model is told. Three kinds of fix are different:

- replacing a compaction scheme (the way long history gets condensed)
- choosing to drop thinking at a boundary
- changing what Claude is told or trusts

These three go through the project's eval, test suite or outcome checks for its model calls. One exception overrides that rule: a safety fix never waits for the eval.